To keep replies lean, a parcel-tracking agent sets its Claude API thinking type to `"between_tools"`. One conversation now fails with a 400 saying a thinking block is bound to a different conversation, meaning the block failed the prefix check. A colleague proposes the usual quick remedy, `prefix_mismatch_behavior: "drop_block"`.

That remedy doesn't fit here. Both `"between_tools"` and `"disabled"` count as thinking off, and `"drop_block"` needs `"adaptive"`. Switching to `"adaptive"` would turn thinking on and add output tokens.

The developer should remove the invalid thinking by hand instead. That means deleting the block the error names plus every `thinking` and `redacted_thinking` block after it. If the history contains `role: "system"` messages or two messages of the same role in a row, all such blocks go. Everything else stays, the request is sent again, and the removed blocks aren't put back.